**I'm new to this and keep hearing "free wins first" about Claude API costs. What's free about them, and why does the order matter?**

"Free" means free of quality loss. Prompt caching, input-token hygiene, loop hygiene, output-token hygiene and batch processing all reduce what you pay while leaving output quality alone.

The other group is the tradeoffs: budgets, effort, model choice and multi-model architectures. Each of these changes what the model can do, so the saving is paid for in intelligence, and overshooting costs quality that free wins never touch. That risk is why tradeoffs come last. A cheaper model that fails still bills its tokens, and then the retry.

One caution: free of quality loss doesn't mean free of delay. Batch processing in particular adds latency.